Drafts that need checking against a house voice, an update that has to be reworked for several channels, and a choice that would be easier with the options in parallel columns are all jobs Claude can build a page for. The first becomes a submission portal where Claude reviews every draft against your writing standards, the second a page that adapts your update per channel, and the third a view that compares options using context such as your files. Each is a custom Claude artifact.